**A minimal Claude Code that can still edit files**

For a fully minimal experience, Claude Code 2.1.50 extended one of its modes to turn off MCP tools, attachments, hooks and the loading of CLAUDE.md files. Direct file editing had come to that mode in version 2.1.49, when the file edit tool joined the Bash tool. The mode is called simple mode, and its identifier is `CLAUDE_CODE_SIMPLE`.